**Setting language, assets and HD mode for Zoom web video**

HD through WebRTC mode in the Zoom Video SDK for Web is an opt-in: the app adds `webrtc: true` to an optional settings object named `options`. That object travels with two other values, a `language` code ('en-US' and 'zh-CN' are examples) and `dependentAssets`, which names the asset source. As shown in the video-sdk skill of the partner-built Zoom plugin in Anthropic's knowledge-work-plugins repository, all three are passed when the SDK is initialized through `client.init()`.

```javascript
await client.init('en-US', 'Global', { patchJsMedia: true, webrtc: true });
```